# Reference card: request settings whose effect depends on the Claude model

A shared request template can behave differently once the model name changes. Check these settings whenever a template is reused.

**`temperature`, `top_p`, `top_k`.** These sampling settings affected watermarking. Anthropic reported on November 3, 2026 that Claude Sonnet 4.6, Claude Opus 4.7, and Claude Mythos 5 text carried its text watermark on the platforms named in "How Claude marks AI-generated content". For Claude Sonnet 4.6, setting any of the three to a non-default value meant the text might lack it.

**`speed: "fast"`.** On `claude-opus-4-8`, fast mode had a removal date of November 30, 2026, announced on October 30, after which such requests were to return an error. Fast mode expanded elsewhere: on November 9, 2026 it launched for Claude Fable 5.2 and Claude Mythos 5.2, with up to 2.5x faster output at premium pricing. It covered Messages API requests on the Claude API, Claude Models on Google Cloud (Anthropic managed and Google managed), and Microsoft Foundry, which needed a separate deployment.

**`prefix_mismatch_behavior`.** Omitting a field is also a choice. On Claude Fable 5.2 and Claude Mythos 5.2 at launch, leaving this one unset meant a 400 error, on every account, for a request that failed the prefix check. Anthropic's advice before switching was to check whether code changes `system`, `tools`, or earlier messages.

**`computer_20251124`.** With those same two models, this earlier computer use tool avoided a 400 error only on Amazon Bedrock. The November 9 guidance was to move to the computer use toolset.